# Troubleshooting: Claude can access a Claude Code project whose setting shows as off

**Applies to:** Claude Code Projects (public beta). Cross-project access is available on Pro, Max, and Ultra plans.

**Symptom.** Claude in one project can reach another project, although you don't remember opening it, or its **Let Claude access this project from elsewhere** setting shows as off. That setting is in **Project settings > General** of the project being read, at claude.ai/code or in the desktop app. When it's on, Claude in your other projects and Claude Duet can both access the project.

**Cause 1: you allowed the project in Claude Duet.** Access allowed there extends to Claude in your other projects, unless you turned that project's setting off.

**Cause 2: Access all my projects is on.** This switch in Claude Duet's settings lets Claude in your projects access your other projects. It also opens projects whose setting displays as off for either of these reasons:

* You never changed the setting.
* You turned off access to the project in Claude Duet.

**Cause 3: the switch was on earlier.** Turning **Access all my projects** off leaves open the projects it already opened.

**Fix.**

1. Open the project you want closed and go to **Project settings > General**.
2. If **Let Claude access this project from elsewhere** is on, turn it off.
3. If it already shows as off, turn it on and then off again.

The switch then can't open this project to your other projects.

**Side effect.** Claude Duet loses access to the project as well.